**Q: Which tool calls does a catalog audit start with in anthropics/commerce-agents, and what gets checked?**

Under the merchant agent's catalog-listings skill in Anthropic's repository, an audit begins with `search_listings`, called with an empty query and the quality filter. Claude then calls `get_listing` on the candidates to read their full records. The skill asks for the same four measurements on every listing:

- missing attributes
- descriptions too thin to search on
- a category that the record contradicts
- no image where the product type usually has one

The last check is conditional. A listing without an image counts as a finding where its type usually has one.